Code review at a concert-ticketing startup stalls on one comment: "We're letting the venue-research agent hand work to copies of itself now. Which extra opt-in header turns that on?"

None does. Delegation between agents is a multiagent session in Claude Managed Agents, a beta feature covered by the `managed-agents-2026-04-01` beta header. The SDK sets that header automatically on all `client.beta.agents.*` and `client.beta.sessions.*` calls, and multiagent requires no additional one. In Python, the change is the `multiagent` block, plus a `system` line on when to start a dynamic workflow run:

```python
agent = client.beta.agents.create(
    name="Venue researcher",
    model="claude-opus-5-6",
    system="Delegate each venue to a copy of yourself, then combine the reports. When dozens of venues need reading, start a workflow run.",
    multiagent={"type": "multiagent_20261001",
                "subagents": {"type": "enabled", "predefined_agents": [{"type": "self"}]},
                "workflows": {"type": "enabled"}},
)
```